**"Claude Code refuses the marketplace name"**

`claude plugin list` and the **Errors** tab in `/plugin` show this message for each plugin from a registered marketplace whose name imitates an official Anthropic one. It begins like this:

```text
Claude Code refuses the marketplace name "anthropic-plugins-v2"
```

The marketplace itself gets a different error: `Claude Code refuses this marketplace's name: it looks like one of Anthropic's own`. Before v2.1.282, `claude plugin list` and `/plugin` reported these plugins as failed to load and didn't name the marketplace's name as the cause.